**Federation rule for pushes to main on GitHub Actions**

*I was going to match on the token's subject to limit Claude API access to pushes on main. How do I write that with the Anthropic Terraform provider?*

Match claims instead, because GitHub Actions writes the subject in more than one format. A federation rule lets matching workflow runs act as a service account. This one references an issuer, service account and workspace defined in the same configuration:

```hcl
resource "anthropic_federation_rule" "deploy" {
  name      = "research-deploy"
  issuer_id = anthropic_federation_issuer.github.id
  match = {
    claims = {
      repository_id       = var.github_repository_id
      repository_owner_id = var.github_repository_owner_id
      ref                 = "refs/heads/main"
      event_name          = "push"
    }
  }
  oauth_scope = "workspace:developer"
  target = {
    service_account = { service_account_id = anthropic_service_account.ci.id }
  }
  workspace_id = anthropic_workspace.research.id
}
```

It applies when a push to the repository's main branch starts a run. Both variables are strings holding numeric GitHub IDs.